**What does "Stopped watching Artifact" mean, and how do I fix it?**

*Came back to my terminal and saw a line saying Claude Code stopped watching my dashboard, with "(idle)" after it.*

The session is no longer watching that artifact, your published page on claude.ai, for comments. The message reads `Stopped watching Artifact: <name>` and ends with one of three reasons: `(idle)`, `(connection lost)`, or `(made room for a newer watch)`. A watch that Claude Code started on its own can end after several hours without activity.

For any of the three, ask Claude to republish the artifact, which restarts the watch. This differs from stopping the task yourself in `/tasks`, where republishing doesn't bring replies back. Comment watching needs Claude Code v2.1.228 or later.